A developer at a university is building a small table that shows which directory group leads to which kind of seat. Her parser crashes on some rows because the seat value is empty, and she wonders whether the data is broken.

It isn't. She is reading `current_mappings` from the `org_sso_seat_tier_mappings_updated` activity, which the Compliance API returns from `GET /v1/compliance/activities`. That array lists the mappings from identity provider groups to seat tiers after the update. Each entry has `idp_group_name`, a string naming the identity provider group, and an optional `seat_tier`, the seat tier assigned to members of that group. When a mapping assigns no seat, `seat_tier` is null:

```json
{ "idp_group_name": "visiting-lecturers", "seat_tier": null }
```

Her table should show such a row as "no seat" and not treat it as an error.